**Offboarding checklist: Claude artifacts made by a departing member (Team and Enterprise plans)**

A creator's departure doesn't unshare their work. Artifacts shared with the organization remain shared, so an admin should go through the items below.

- **Explore.** On Team plans, any of the person's artifacts that were showing on Explore stay there. On Enterprise plans, they remain only if someone turned on "Show on Explore," an owner added them, or they're featured. An owner or Admin can remove them.
- **Artifacts that should no longer be shared.** An Owner or Primary Owner opens Organization settings > Artifacts, looks the artifact up by name under Published artifacts, and picks "Stop sharing with [organization name]" or "Delete" from its menu.
- **Email invitations (beta) the person sent.** Pending ones stop working once the sender leaves, as they also do if a sender loses edit access. People who already accepted keep their access until someone removes them. Deleting the artifact cuts off everyone who was invited.
- **Legacy artifacts.** These are the artifacts that show "Share & copy link" instead of "Share" on Team and Enterprise plans. They don't appear under Published artifacts, they can't be transferred, and only the creator can unshare them. After the creator has gone, two routes remain. You can add the person back with the same email address so that they can unshare the artifact. On Enterprise plans, you can instead permanently delete the chat it was made in through the Compliance API.

Since only the creator can unshare a legacy artifact, asking them to do it while they're still a member avoids both workarounds.